Last spring a regional sports site measured how well Claude wrote its match recaps, using a script in a temporary folder. Now the editors want a rewritten prompt, and the script is gone, so nobody can say whether the new version is better or worse.

An eval for a Claude-powered application (input examples, a runner that calls the app, and a grader) is only useful if it can be rerun: on the next model, on next quarter's traffic, or after the next prompt rewrite. For that reason the claude-api skill's `/claude-api build-eval` workflow ends with a step that makes the eval durable. It counts the eval's files and bytes, asks whether to commit the eval, commit it with its transcripts, or leave it uncommitted, and then carries out the choice. Had the site taken the recommended commit, the recap check would still be in the repo.